Onboarding notes for a food-delivery company's menu-description writer need a link to whatever says how Anthropic uses data. The developer has several legal pages open, and a colleague mentions that the company once signed a custom contract with Anthropic. The writer calls Claude through Microsoft Foundry.

Which document to link depends on that contract.

Without a negotiated agreement that covers Foundry, Anthropic's data use terms are in two places: the Commercial Terms of Service at https://www.anthropic.com/legal/commercial-terms and the Data Processing Addendum at https://www.anthropic.com/legal/data-processing-addendum.

With a negotiated agreement that covers Foundry, that agreement is the one to consult instead. The developer therefore needs to confirm whether the custom contract covers Foundry before pointing to it.

In both cases, and under both hosting options (Hosted on Azure and Hosted on Anthropic), Microsoft's terms also apply to the company's use of Foundry, so the notes should mention them too.